Lucía is building an internal admin form where a colleague picks a tracing backend and a workspace, then clicks "detach". She has two identifiers in hand and isn't sure which goes where in the request.

The form should call the Claude API's beta Remove a Telemetry Destination Workspace endpoint, which takes one workspace off the list of a telemetry destination (the receiver of workspace spans). Both identifiers are string path parameters:

- `destination_id` is the ID of the destination and looks like `tdst_...`.
- `workspace_id` is the ID of the workspace to remove and looks like `wrkspc_...`.

```
DELETE /v1/organizations/telemetry_destinations/{destination_id}/workspaces/{workspace_id}
```

The destination comes first in the path and the workspace last. Lucía uses the two prefixes in her form to catch swapped values before anything is sent.